**Q: Is there a quick way to get the Claude phone app from inside Claude Code, without searching the store myself?**

Yes. Run this command inside Claude Code:

```text
/mobile
```

Claude Code shows a QR code for claude.ai/mobile. Scan it with your phone and the link opens the right app store for that phone, where you can install the Claude app (available for iOS and Android).

This QR code only gets you the app. It is different from the one Remote Control displays beside a session URL. Remote Control is the feature that connects the Claude app to a Claude Code session running on your machine, and scanning its QR code is how you reach that session from the app.